**MCP Logging: deprecation status**

Logging, the Model Context Protocol (MCP) feature through which servers send structured log messages to clients, is deprecated as of protocol version `2026-07-28`. The change came through SEP-2577. Deprecation does not remove the feature at once. Under the MCP feature lifecycle policy, Logging stays in the specification for at least twelve months after the release of the `2026-07-28` revision, and only after that period does it become eligible for removal. New implementations SHOULD NOT adopt it in the meantime.